**Needs approval and Always allow as ways to unblock a connector tool**

**Needs approval** and **Always allow** are the two tool permissions that restore an interactive connector tool you set to **Blocked** in Claude. Select either one in the same place where you blocked it. On claude.ai and in the Claude desktop app, that is the connector's **Interactive tools** group under **Tool permissions**. In Claude for iOS and Android, it is the connector's tool list, reached through **+** in the message box and then **Connectors**. A tool blocked by an Owner for a Team or Enterprise organization is different, since individual users can't override that restriction.